Think of a model entry as the workaround for a model list that a self-hosted Claude Managed Agents server can't read. With `inference.provider` set to `anthropic` or `bedrock`, the entry lets the server use a model newer than its release without the list. Give the entry an `effort_default`; if you leave that out, the model can inherit an earlier model's default effort level. Because this is a settings change, restart your servers afterward.